**Q: How does Anthropic get the signing keys for an identity provider I register with Terraform, and what choices do I have?**

The optional `jwks` attribute of `anthropic_federation_issuer`, in the Anthropic Terraform provider, sets how signing keys are obtained. JWKS stands for JSON Web Key Set, a collection of JSON Web Keys (JWKs). The default method is OIDC discovery.

Three nested options are available under `jwks`. The `discovery` option holds settings for OIDC discovery. The `explicit_url` option has a `url` string that gives the JWKS endpoint directly. The `inline` option has `keys`, a string containing inline JWK objects. Removing `jwks` from the configuration later keeps the current value.